The `betas` argument of `client.beta.messages.create(...)` in the Anthropic Python SDK sets the `anthropic-beta` header. Message threads, a Claude API beta in which the server briefly keeps a conversation so later turns send only new messages, need this value:

```python
betas=["message-threads-2026-08-12"]
```

When you build thread requests yourself, pass it on the create request that opens the thread and on every continue request after it. The set of betas is a fixed field, so the list has to match the create request throughout. A different set returns a 400 error with the code `thread_fingerprint_mismatch`.